A public library system uses Claude for government, and its organization owner, Mei, wants her own combination of models and spending limits for catalogers. She has two worries: whether a neighboring organization could place people on her setup, and whether it will fill up when seasonal staff arrive.

What Mei needs is a self-managed seat tier. A seat tier sets which Claude models a user may access and how much the user may spend in a given period, and a self-managed tier is one that the organization creates itself. Only her organization can use it. It also has no seat limit unless one is set, so it won't fill up by default. She creates it at **People > Tiers** in the organization admin portal with **New seat tier**, provided her tenant has allowed organizations to manage their own seat tiers.